When Claude wants to save notes in a fresh file through the Claude API memory tool, it sends a location in `path` and the text to store in `file_text`. Once the file is written, the developer's handler is expected to confirm with `"File created successfully at: {path}"`. The command behind this exchange is `create`, as in this request for a meeting-notes file:

```json
{"command": "create", "path": "/memories/notes.txt", "file_text": "Meeting notes:\n- Discussed project timeline\n"}
```

For that input the confirmation reads `File created successfully at: /memories/notes.txt`.